# How to run fakechat with Claude Code

fakechat is a Claude Code plugin from the `claude-plugins-official` marketplace. It gives you a simple browser page for testing the channel contract without an external service: whatever you type in the browser goes to your Claude Code session, and the replies come back to the same page.

**1. Start a session.** The install step is a Claude Code command, so run `claude` first.

**2. Install the plugin.** Inside the session, enter:

```
/plugin install fakechat@claude-plugins-official
```

**3. Exit and relaunch with the channel flag.** Installing is not enough. The fakechat server won't connect unless Claude Code is started with the flag, so leave the current session and open a new one:

```sh
claude --channels plugin:fakechat@claude-plugins-official
```

**4. Find the URL.** When the server starts, it writes its address to stderr, the standard error stream:

```
fakechat: http://localhost:8787
```

If you want a port other than 8787, set `FAKECHAT_PORT`.

**5. Open the address and type.** Load the URL in a browser and send a message. The assistant replies in-thread.

Notice that the two commands name the plugin slightly differently. The install command takes `fakechat@claude-plugins-official`, while the relaunch command adds the prefix `plugin:` and passes the result to `--channels`. They also run in different places: `/plugin install` is typed inside a running Claude Code session, and `claude --channels` is the shell command that starts the new one.